Whenever a new model launches, Daniel's lab chat fills with leaderboard screenshots. He has no idea whether a higher public score means the model is better at annotating his variants or drafting his methods sections, and he ends up switching tools on a hunch.

The Claude Academy course AI Fluency for Scientists (beta) teaches that public scores say little about your own work. Its section "Set benchmarks for the progress that matters to you" gives a repeatable way to measure whether AI is improving at the tasks you care about, and has you decide in advance what you will do when it does. Daniel would leave with his own five-task benchmark, so that when the next model arrives he can tell in minutes whether it is better at his work.